Which usage figures should a test of Claude API prompt caching display? All four, and for both calls. Cache writes appear in `cache_creation_input_tokens` and cache reads in `cache_read_input_tokens`, while `input_tokens` counts regular input and `output_tokens` counts what the model generated. Printing the complete set for a request and for its byte-identical repeat lets a developer compare the pair meter by meter. The scratch script that does this is the cache probe, used when a project has no usage history to read. Each run spends real tokens.